**EBRI's 2026 Retirement Confidence Survey**

EBRI's 2026 Retirement Confidence Survey reported that over four in 10 American workers say they don't know who to go to for good financial or retirement planning advice. Anthropic cited this result in its announcement of Claude for Financial Advisors, a suite of connectors and workflow skills. Anthropic argued that time an advisor saves on prep and paperwork can go to a current client or to a new household the advisor doesn't yet have capacity to serve.